The board of a hotel group asks its new security chief, Grace, a direct question: what are other large companies doing about AI agents, and why do some deployments go badly? She has no comparison to offer.

One part of Anthropic's on-demand webinar "Secure the Advantage: A CISO's Guide to Agentic AI" is devoted to this, under the heading "Where your peers are landing." Anthropic says it covers what CISOs (chief information security officers) who are already deploying agentic AI at enterprise scale are prioritizing. It also covers the patterns that separate thoughtful rollouts from the ones generating incidents. The topic responds to a gap Anthropic identifies: CISOs often have to approve agentic use cases without a peer benchmark to work from. Jason Clinton, Deputy CISO at Anthropic, is the featured speaker.